Before a ski resort's lift-maintenance planner ships, its developer fills in an architecture record with a row for how each platform feature handles data. One row is still empty: the behavior where Claude reasons after a sensor lookup returns and then decides which check to run next.

That behavior is interleaved thinking, meaning thinking that happens between tool calls. Its data handling entry has three parts:

- **Zero data retention:** eligible, with restrictions that apply to Covered Models.
- **HIPAA:** eligible.
- **Applicable endpoint:** `/v1/messages`.

The developer writes the zero data retention status together with its qualifier, since the eligibility comes with restrictions for Covered Models. The endpoint column gets `/v1/messages`, the one endpoint listed for interleaved thinking's data handling.